The scope of Enterprise Frontier Safeguards (EFS, beta) on Claude Platform is the whole workspace. Once EFS is turned on there, it covers each request made in that workspace, whichever model the request goes to. A team that wants EFS on only part of its traffic has to split that traffic across separate workspaces. EFS cannot be used in the Default Workspace.